The Anthropic Partner Academy offers preparation courses for each credential in the Claude Certification Program. The exams themselves are available to members of the Claude Partner Network. A firm can join that network and register its practitioners at claude.com/partners, and Anthropic states that membership is free.